Hana, a mobile developer, is clearing out background work in Claude Code before lunch. A review she started with `/ultrareview` is still running, and she is nervous that one stray keypress in the list will kill it.

The background tasks list, opened with `/tasks`, has a safeguard for this since Claude Code 2.1.281. Pressing `x` on a running `/ultrareview` now asks for confirmation before stopping the review. If Hana hits `x` on that row by mistake, she gets a question first and the review is not stopped by the keypress alone. If she does want to end it, she presses `x` and then confirms. The change is described specifically for a running `/ultrareview`.